**`enableAllProjectMcpServers` in the Claude Code Base Action**

`enableAllProjectMcpServers` is a Claude Code setting that the Claude Code Base Action (`anthropics/claude-code-base-action@beta`) always sets to `true`. The stated reason is to ensure that MCP servers work correctly. A workflow can supply other Claude Code options through the action's `settings` input, as inline JSON or a file path, but this particular value is set to `true` by the action itself on every run.